**Why a webhook secret has to be regenerated a second time**

Regenerating the signing secret of an Anthropic organization webhook endpoint is not always a one-time task. A replacement in Terraform produces a different endpoint, and that endpoint has its own new secret. The user then repeats the API call `POST /v1/organizations/webhooks/{webhook_endpoint_id}/regenerate_signing_secret` and stores what it returns. The rule holds for endpoints represented by `anthropic_beta_organization_webhook` in the Anthropic Terraform provider, which is in public beta and does not store the secret.